Label checks in Inference hooks are the way to allow or deny uploads according to a file's Microsoft Purview sensitivity label, a classification such as Confidential. Anthropic's Compliance API has a different role: it shows the labels that a file had at upload, through the `purview_sensitivity_labels` field. That reporting is in beta for Claude Enterprise organizations.